**Microsoft's OpenSSH Server for Claude Desktop SSH sessions on Windows**

Microsoft's OpenSSH Server is the SSH server to use when the remote machine for a Claude Desktop SSH session runs Windows. The shell that the server starts can be `cmd.exe`, Windows PowerShell 5.1, or Git Bash. Sandboxing differs from a Linux or macOS remote machine: Claude Code runs on native Windows in these sessions, and on native Windows it runs commands unsandboxed.